An outage in your assertion callback or your OAuth token endpoint costs a self-hosted Claude Managed Agents session its current turn, but you can keep using the session. These are the two services that the server depends on under the `oauth_exchange` supplier to obtain short-lived model gateway tokens. The ended turn is reported as a `session.error` event of type `model_request_failed_error`. To learn why it happened, open the server log and find the line containing `credential supplier failed`.